A Node.js developer at an events agency must write the server code that produces the token a browser needs to enter an embedded Zoom call. She wants to know the fields and timing.

In the example from the `build-zoom-meeting-sdk-app` skill, in the Zoom plugin in Anthropic's anthropics/knowledge-work-plugins repository, the Zoom Meeting SDK signature is an HS256 JWT signed with `ZOOM_SDK_SECRET` through `KJUR.jws.JWS.sign` from `jsrsasign`. The payload holds `sdkKey`, `mn` (the meeting number with non-digits stripped), `role` parsed as an integer, `iat` at the current time minus 30 seconds, and `exp` and `tokenExp` two hours after `iat`.

```javascript
const KJUR = require('jsrsasign');

const { meetingNumber, role } = req.body;
const iat = Math.floor(Date.now() / 1000) - 30;
const exp = iat + 60 * 60 * 2;

const header = { alg: 'HS256', typ: 'JWT' };
const payload = {
  sdkKey: process.env.ZOOM_SDK_KEY,
  mn: String(meetingNumber).replace(/\D/g, ''),
  role: parseInt(role, 10),
  iat, exp, tokenExp: exp
};

const signature = KJUR.jws.JWS.sign('HS256',
  JSON.stringify(header),
  JSON.stringify(payload),
  process.env.ZOOM_SDK_SECRET
);
```